**Getting the Anthropic C# SDK's spans into a tracer provider**

To receive spans, the records of traced operations, from the Anthropic C# SDK, an application using OpenTelemetry had one step to take under the tracing released on 2026-10-14 in version 0.2.0 of the Anthropic.GoogleCloud package. The step was to add the SDK's source to the application's tracer provider, the OpenTelemetry object that determines which sources are collected. The source to add, written with an asterisk at the end, was:

```
com.anthropic.sdk.csharp*
```